# A conversation about leaving the Claude telemetry destinations beta

Two engineers are discussing tooling that manages Claude API telemetry destinations, the OTLP endpoints that receive OpenTelemetry spans.

**Noor:** Our scripts still send `anthropic-beta: telemetry-destinations-2026-08-11`. Are they broken?

**Tomas:** No. Requests with that header keep working, including those from SDK and CLI versions released during the beta, and their responses use the beta's field names.

**Noor:** So I can upgrade the Anthropic SDK, keep calling the methods under `beta`, and see the old names?

**Tomas:** That's the trap. The upgraded SDK and CLI keep those methods, but they send no header, so you get only the new names. Upgrade, and move the calls out of `beta`.

**Noor:** Which names change?

**Tomas:** Three health fields gain a `traces` level. `delivery_health.last_error` becomes `delivery_health.traces.last_error`, `delivery_health.last_success_at` becomes `delivery_health.traces.last_success_at`, and `delivery_health.last_error_at` becomes `delivery_health.traces.last_error_at`.

**Noor:** Anything outside delivery health?

**Tomas:** The response to a delete request. The beta put the identifier in `id`. Without the header it is in `telemetry_destination_id`.

**Noor:** That covers the management calls. What about saved queries in the observability platform?

**Tomas:** Search them for `anthropic.compaction`. If a query reads a compaction's model or token usage from those spans, migrate it to the `anthropic.model_request` spans that sit under them.

**Noor:** Then my list is the header, the `beta` calls, four field names and the compaction queries.